The merchant portals in the Claude for commerce examples show the operator side of the open-source blueprint over fictional data. Retail's portal has a daily digest, staged restocks, and staged listing fixes. Travel's has an occupancy calendar and date-window rate moves. Telecom's has plan mix, price moves that state the lines affected, and protected regulated fees. Entertainment's has event pacing, hold releases that add real capacity, and fee-preserving price moves.